**I remember the `/competitive-analysis` command in claude-agent-sdk-demos splitting its analysis into five parts. Is that right?**

That's correct. The `/competitive-analysis` slash command, part of the research-agent demo in Anthropic's anthropics/claude-agent-sdk-demos repository, lays out a five-part analysis framework for the company or product being studied. Its numbered headings, in order, are:

1. Company/Product Overview
2. Product/Service Analysis
3. Market Position
4. Recent Developments
5. Strategic Direction

These headings appear under "Analysis Framework" in the command's prompt file, `research-agent/.claude/commands/competitive-analysis.md`, and each one has its own short list of points for the agent to cover.